In `tres-tx-story`, a skill in the TRES Finance plugin for Claude Code, the token symbol in a diagram's arrow label is handled by its length and form. Symbols of 6 characters or fewer, such as ETH, USDC, DAI and CRV, are used as-is. Symbols of 7–10 characters stay unchanged only if the full label fits. Any symbol longer than 10 characters, containing `+`, or naming a compound LP token is replaced with `"LP tokens"`.